Five environment variables carry the Workload Identity Federation settings in the pattern recommended for production workloads on the Claude API:

```
ANTHROPIC_FEDERATION_RULE_ID
ANTHROPIC_ORGANIZATION_ID
ANTHROPIC_SERVICE_ACCOUNT_ID
ANTHROPIC_WORKSPACE_ID
ANTHROPIC_IDENTITY_TOKEN_FILE
```

Inject them for each environment and ship an identical container image everywhere. The Anthropic SDK client is constructed with no arguments, so it resolves credentials from environment variables or from the active profile. A leftover `ANTHROPIC_API_KEY` ranks above federation and silently overrides it, so confirm that it is unset.